**Adding a chart or dashboard to hill-climbing results**

Suppose a developer reading the lite report (`build-report-lite.mjs`) from a `/claude-api hillclimb` eval run asks for a chart, a dashboard or an on-page diff. Swapping `report.html` for a custom version is the wrong response, because that file has to stay in place. The claude-api skill's report schema includes guidance for pages beyond `report.html`, and under it any requested view that goes past what the report shows is built as an extra page alongside the original.